**Which image formats work for MCP resource icons**

PNG and JPEG are the formats that every icon-rendering client is required to handle under the Model Context Protocol (MCP) 2026-07-28 schema: `image/png`, `image/jpeg` and `image/jpg` are a MUST for such clients. WebP (`image/webp`) and SVG (`image/svg+xml`) sit at the SHOULD level, and SVG scales well but calls for security precautions. These requirements apply only to clients that support rendering icons. A server offers its sized images for display in a user interface through the optional `icons` array of a `Resource`.